**Q: A coworker told me to type /doctor to diagnose Claude Code, but `claude` doesn't even launch. Where am I supposed to type it?**

Your coworker's advice assumes a running session, because `/doctor` is a slash command entered inside Claude Code. For the case where the `claude` command won't start at all, there is a shell version. Run this at your regular terminal prompt:

```
claude doctor
```

Note that there is no slash: `doctor` follows `claude` on the command line. The two forms cover different situations. Use `claude doctor` from the shell when Claude Code fails to start. Use `/doctor` once you're inside a session, where it checks your installation, settings, extensions, and context usage and proposes fixes that it can apply after you confirm.